The call failed instantly, and no request ever left the machine. That was the report from a developer whose study app turns lecture transcripts into long revision guides with Claude. The only recent change was raising the output limit to 25,000 tokens.

The Anthropic TypeScript SDK (`@anthropic-ai/sdk`) caused this with a check that runs before sending. It uses `max_tokens` to estimate how long a non-streaming Messages request could take. Any value greater than 21,333 produces an estimate of over 10 minutes, so the SDK throws an `AnthropicError` and doesn't send the request.

```typescript
await client.messages.create({
  max_tokens: 25000, // above 21,333: throws AnthropicError
  messages: [{ role: "user", content: "Write a revision guide." }],
  model: "claude-opus-5-6"
});
```

`AnthropicError` is the parent class of `APIError`, so an error handler that checks only for `APIError` misses it. Streaming the response is the recommended fix. Setting any `timeout` value turns the check off.